Ski-resort staff built a booking agent on Claude Opus 5.5. Lift-pass prices can change while Claude is partway through checking availability, and the developer has been slipping the new price into the guest's message as if the guest had typed it.

The price comes from the operator, so the Claude API offers another place for it: a `role: "system"` message, which Claude treats as coming from you. On a model that accepts mid-conversation system messages, add it after the user message that holds the tool results:

```json
{
  "role": "system",
  "content": "The adult day pass price has changed to 84."
}
```

Send one only when the value has changed, and leave it in place afterward, because deleting or rewording it makes later thinking invalid. If the agent moves to Claude Sonnet 5.5, note that it can ignore operator instructions as a prompt injection when they come after every tool result.